The contributor license grant in SEP-2133 (Model Context Protocol extensions proposal, created 2025-01-21) applies to submissions to official MCP extension repositories. Contributors represent that they have legal authority to grant the rights and that the work is original or they hold sufficient rights to submit it. The Linux Foundation and recipients of the specification receive a perpetual, worldwide, non-exclusive, no-charge, royalty-free, irrevocable license to reproduce, prepare derivative works of, publicly display, publicly perform, sublicense and distribute the contribution, and to make, have made, use, offer to sell, sell, import and otherwise transfer implementations. No other intellectual property rights are granted, including by implication, waiver or estoppel.